**Ready-made help for slides, spreadsheets and documents**

A developer who wants Claude to work on presentations, spreadsheets, PDFs or documents can draw on instructions and files that Anthropic has already packaged for those tasks. The pre-built packages include ones with the IDs `docx`, `pdf`, `xlsx` and `pptx`. Each bundle is specific to its task, and Claude loads it when it is relevant to the work at hand. On Claude Platform these bundles are called Agent Skills, and the Messages API enables them through the `container` parameter together with code execution.